**`container.id` in a code execution response (Python SDK)**

`container.id` identifies the sandbox in which the Claude API code execution tool ran Claude's code. Sending that value in the top-level `container` parameter of the next request reuses the same sandbox, which is how files Claude created remain available between requests. The ID works until the container expires, 30 days after creation.

```python
import anthropic

client = anthropic.Anthropic()
tools = [{"type": "code_execution_20250825", "name": "code_execution"}]

first = client.messages.create(
    model="claude-opus-5-6",
    max_tokens=4096,
    messages=[{"role": "user", "content": "Save the first 50 primes to /tmp/primes.txt"}],
    tools=tools,
)

second = client.messages.create(
    container=first.container.id,
    model="claude-opus-5-6",
    max_tokens=4096,
    messages=[{"role": "user", "content": "Sum the numbers in /tmp/primes.txt"}],
    tools=tools,
)
```